For a conference-organizing tool, one lead agent hands out work to helpers that deal with catering, venues, and speakers. The developer fears that a helper's request for approval will go unseen unless every helper is watched separately.

In a multiagent session of Claude Managed Agents (beta), those helpers are subagents, and the server takes care of surfacing their requests. It cross-posts a subagent's blocking events to the session's primary thread. Blocking events are the ones that hold work up until the app answers: custom tool calls, which the app's own system runs, and tool calls that need confirmation under a permission policy.

When the catering subagent asks to place an order, the call is therefore visible on the primary thread. The app answers by the usual sequence: `user.tool_confirmation` when `evaluated_permission` is `ask`, and `user.custom_tool_result` after running an allowed custom tool.